# Decision Guide: Credentials, Library, and Model for a Claude API Project

Three choices come up early in a Claude Platform project, and each has its own reference.

**How will the code authenticate?** The Claude Platform Authentication guide compares four methods: CLI sign-in, Workload Identity Federation, App Attest, and API keys.

| Situation | Method |
|---|---|
| Local development | CLI sign-in with `ant auth login` is recommended |
| Code in CI or on a server with an identity provider | Set up Workload Identity Federation |
| You have created an API key | Export it as `ANTHROPIC_API_KEY` |
| You are considering App Attest | Check it against the other three in the Authentication guide |

After a CLI sign-in, both the SDK and the `ant` CLI pick up your credentials automatically, unless `ANTHROPIC_API_KEY` is set.

**Which language will call the API?** Anthropic supplies client SDKs, meaning libraries that call the Claude API from your own code. The Client SDKs reference covers Python, TypeScript, C#, and other languages. The quickstart also includes working programs in Java, PHP, Ruby, and Rust.

**Which model will answer?** Claude models can be weighed on two axes, capability and cost. The Models overview sets out that comparison, so consult it before you settle on the model that your requests name.